The switch to Claude API version `2026-10-21` belongs in the same release as the code fixes it calls for. Those fixes come from two places: each breaking change in the API version that affects the integration, and the code changes required by the new SDK or CLI version. As an example of the first kind, a Messages API request on `2026-10-21` that sends `temperature`, `top_p` or `top_k` returns a 400 error. Test the integration against `2026-10-21` before releasing.